The `marketplace_deleted` activity belongs to the Claude Compliance API activity feed, the paginated list of compliance activities served by `GET /v1/compliance/activities`. It means that an admin deleted an organization marketplace. The deleted marketplace is identified by the string field `marketplace_id`. The activity also includes an `actor`, along with the optional fields `id`, `created_at`, `organization_id` and `organization_uuid`.